**Q: Someone added `inference_geo: "us"` to our Claude Opus 4.8 requests on Claude Platform on AWS, and costs went up. Related?**

Yes, that setting raises the price. On Claude Platform on AWS, `inference_geo: "us"` applies a 1.1x pricing multiplier for Claude 4.6 and later models, which includes Claude Opus 4.8. That model's base input price is $5 per million tokens, so the multiplier brings it to $5.50. In Claude Consumption Units (CCUs), the $0.01 USD unit on your AWS bill, that is 550 instead of 500 before any negotiated discount.

The default value is `inference_geo: "global"`, which uses standard pricing. If you have no reason to keep inference in the US, go back to the default and the 1.1x multiplier no longer applies.